**Input** and **Output**, under **Peak tokens per minute** on the Claude Platform on AWS **Request higher limits** form in the Claude Console, take peak figures and not daily totals. Leave tokens read from the cache out of **Input**, because for most models they don't count toward input-token limits. The two numbers apply to each model selected on the form. When one model needs other values, add them in **What are you building, and why do you need higher limits?**.